Context and output limits do not separate the current Claude models, since all offer 1M tokens of context and 128K max output. Price per million input / output tokens does. The lowest rate, from $0.10 / $0.50, belongs to Claude Haiku 5.5 (adaptive thinking, June 2026 knowledge cutoff). At $2 / $10 sits Claude Sonnet 5.6 (adaptive thinking always on, October 2026). The highest rate, $8 / $40, is for Claude Fable 5.2 (adaptive thinking always on, June 2026). Claude Opus 5.6 completes the lineup. Adaptive thinking means that the model decides how much to think.